**Upper bounds on agent prompt length**

Past 10,000 words, an agent's system prompt is too long and brings diminishing returns, according to `system-prompt-design.md` in the plugin-dev plugin (anthropics/claude-plugins-official). The fullest size it recommends is roughly 2,000-5,000 words. That range holds embedded examples, many edge cases, several output formats, extensive quality standards, a detailed process in multiple phases, a comprehensive set of responsibilities and a full role with background. The guide names this tier the Comprehensive Agent.